A father of three keeps finding charges that repeat every month: streaming services, a gym, a language app that one of the kids abandoned. He wants to see what is renewing without searching through statements. His spending is tracked in Copilot Money, a personal finance app, and its connector for Claude lists four tools for recurring charges:

```
get-recurrings
get-recurring-payments
get-recurring-key-metrics
get-recurring-aggregated-key-metrics
```

After he adds the Copilot Money connector from the Claude marketplace and connects it, he can ask Claude which subscriptions renewed this week, one of the example questions that Copilot Money gives. The answer is pulled from his own Copilot Money data. The connector is currently read-only: it can view that data, but it cannot change transactions, categories, or budgets.